**Decision guide: which Claude Tag plugin fits the work?**

The GitHub repository anthropics/claude-tag-plugins offers 19 plugins for Claude Tag (@claude). This guide matches nine of them to everyday tasks.

**If the work is tracked as tasks or issues:**

- Choose asana for listing, searching, creating and updating, across tasks, projects, sections and comments.
- Choose jira for JQL searches, creating and transitioning issues, comments and sprints.
- Choose linear for issues, projects, cycles and teams.

**If the information sits in documents:**

- Choose confluence to search pages, to read, create or update content, and to work with spaces and comments.
- Choose google-drive to search, read, upload and share files, handle folders, and export Docs and Sheets.
- Choose notion for search, pages, databases, blocks and block children.
- Choose enterprise-search to search across all connected sources, read documents and submit relevance feedback.

**If the records concern customers, in a CRM (customer relationship management) system:**

- Choose hubspot for contacts, companies, deals, tickets, CRM search and associations.
- Choose salesforce to query records, perform CRUD (create, read, update, delete) on objects, describe schema and send composite requests.

**If none of these apply,** ten plugins remain: bigquery, claude-tag-data-viz, claude-tag-oncall, claude-tag-troubleshoot, datadog, grafana, pagerduty, redshift, sentry and snowflake.